In a real estate app, Claude has told an agent that a market report is being generated and has ended its turn. The agent then types, "Which neighborhoods does it cover?" The developer wonders whether to block the chat until the report exists.

Blocking isn't needed with async tools on the Claude API. The report is a custom tool call that was answered as running, and its output will arrive as a late result. What to send depends on whether that output is ready:

- With nothing ready, send the agent's message as usual. The report call stays running.
- With a result ready, place its `tool_result` block ahead of the agent's text in the same `user` message.

Claude Haiku 5.5 is the exception: send the ready result in its own request and the agent's text after Claude's response.